Before connecting anything, a plumbing company's office manager wants to see what a finished proposal for paying vendors looks like. The ap-processor skill in Anthropic's Small Business plugin includes a made-up example, Ray's Thursday run:

- 11 bills, USD 22,140 total
- 2 past due: Johnstone USD 1,880 (18 days), Ferguson USD 940 (7 days)
- 1 discount available: Watsco USD 6,200 at 2/10, worth USD 124 if paid by Friday
- 3 held: two with quantity variances, one with an unreadable total
- Balance after the run, per the cash snapshot: USD 31,400, and payroll of USD 18,900 clears on the 15th

Approval is then requested in one question that states the amount out, the balance left and the upcoming payroll: "That's USD 22,140 out on Thursday, leaving USD 31,400 against an USD 18,900 payroll on the 15th. Send it?"